Holding the identity token in memory, with no file written anywhere, is the reason to pick one of two setups when an Idira Secure Workload Access (SWA) workload calls the Claude API through Workload Identity Federation. The token is the JWT-SVID, a short-lived JWT carrying the workload's SPIFFE ID. The in-memory choice is called a token provider: a function that asks the SWA Agent for the JWT-SVID on the Anthropic SDK's behalf. Check first that your language supports it, since it isn't available everywhere and requires a third-party SPIFFE library. The alternative is a file that spiffe-helper refreshes.